**Where marketplace error codes appear in a validation response**

The code `marketplace_sync_manifest_not_found` appears in `manifest_error_code`, beside `manifest_error`. The code `marketplace_sync_plugin_missing_manifest` is an `error_code` inside a `plugin_errors` entry, which also has `name` and `error`. The code `marketplace_sync_zipball_symlink_dangling` is an `error_code` paired with a `message` in the `warnings` list of a named `plugin_warnings` entry. Together with `valid`, `commit_sha`, `ref` and `total_plugin_count`, these make up the example 200 response, with `type: "plugin_marketplace_validation_report"`, of Validate Plugin Marketplace Repository in the Claude Enterprise Plugins API.